**Reverting an agent's file edits in the Claude Agent SDK**

Suppose an agent built with the Claude Agent SDK edited several files and you want to take a snapshot of those changes or roll them back. The session, which is the agent's stored conversation history, is the wrong tool here, because it saves what was said and done in the conversation and leaves the filesystem out. The feature to use for snapshotting and reverting the agent's file changes is file checkpointing.